**Debugging order for a computer use 400: version first, header second**

Rechecking headers is wasted effort when a Claude model returns a 400 saying that it doesn't support a computer use tool type. Acceptance depends on the model, and including the version's beta header leaves the outcome unchanged. Look instead at what the model takes. Some model and platform pairs have an earlier tool version listed, though not every pair is guaranteed one. Models that support the computer use toolset accept it under the type name `computer_toolset_20260801`.